While prototyping a travel-itinerary assistant, a developer chats with Claude Sonnet 5.6 on claude.ai and becomes curious about the standing instructions that the model works under there. She tries coaxing them out through clever questions and pastes the fragments into her notes, unsure whether they are accurate.

The guesswork is unnecessary. Those standing instructions are a system prompt, and Anthropic publishes the one that Claude Sonnet 5.6 uses on claude.ai and the Claude apps. It appears in the system prompts release notes, at https://platform.claude.com/docs/en/release-notes/system-prompts/claude-sonnet-5-6.

She can read the published text directly and discard her reconstruction. The scope is specific: this is the prompt for Claude Sonnet 5.6 on claude.ai and in the Claude apps. It gives her a reliable reference while she drafts instructions for her own assistant, which calls `claude-sonnet-5-6` through the Claude API.